**Lost thinking and a cache miss after a text message**

A conversation using thinking and prompt caching on the Claude API caches well through several tool results. Then the user sends plain text, all of Claude's previous thinking blocks are removed from context, and the cache is invalidated. Non-tool-result user content triggers this on any model outside the list that preserves thinking by default. That list consists of Claude Haiku 5.5, every Claude Fable and Claude Mythos model, Claude Opus 4.5 and later Opus models, and Claude Sonnet 4.6 and later Sonnet models.